# Decision Guide: Region, Capacity, Speed and Time Limit in the Beta Messages API

Four optional body parameters of the beta Messages API (`POST /v1/messages`) control how a request is served. Each answers a separate question.

| Question | Parameter | Values |
|---|---|---|
| Where is inference processed? | `inference_geo` | A string naming the geographic region |
| Which capacity serves the request? | `service_tier` | `"auto"` or `"standard_only"` |
| Which inference speed mode applies? | `speed` | `"standard"` or `"fast"` |
| How long does the server work? | `server_timeout_minutes` | An integer from 15 to 60 |

**Set `inference_geo`** when one request should be processed in a specific region. A request that leaves it out uses the workspace's `default_inference_geo`, so omit it when that default is already the region you want.

**Set `service_tier`** to determine whether the request uses priority capacity, if available, or standard capacity.

**Set `speed` to `"fast"`** when you want high output-tokens-per-second inference. Some models require the `fast-mode-2026-02-01` beta header for this value, so confirm the requirement for your model and pass it in `anthropic-beta` where needed.

**Set `server_timeout_minutes`** when the default of 60 minutes is longer than you want the server to spend. The lowest allowed value is 15. The number is an upper bound and is not precise, so it does not suit logic that depends on an exact cutoff.

This request fragment asks for standard capacity, fast mode and a 20-minute bound, and it relies on the workspace's default region:

```json
{
  "service_tier": "standard_only",
  "speed": "fast",
  "server_timeout_minutes": 20
}
```